**Q: We pushed our identity provider settings to Claude Desktop on 3P from a bootstrap server, but they didn't take effect until each person approved them. Is that expected, and can we avoid it?**

It is expected. In Claude Desktop on third-party (3P), `inferenceIdpOidc` (the OpenID Connect identity provider object, since version 2.7032.0) is a consent-required key. When a bootstrap server delivers its value, the value applies only once the user approves it. The exception is when machine-scoped device management set the address of that bootstrap server. The `trustBootstrapDelivery` key overrides this default behavior.

You can also skip approval by delivering the value another way. Anything set in an MDM profile, in the local configuration file, or in the Enterprise Admin Console applies without asking the user.